**Avoiding a new VPC and misattached policies when deploying the re:Invent 2025 agent demo**

Two things go wrong if `cdk deploy` is run directly with no context variables in Anthropic's riv2025-long-horizon-coding-agent-demo, a repository that is now archived: a new VPC gets created, and policies get attached to the wrong role. The settings that avoid this are `vpcId` and `agentCoreRoleName`. ONBOARDING.md therefore tells developers to always go through the Make target that supplies the right values for both on its own:

```bash
make deploy-infra
```